`/fast on` in the dispatch input of Claude Code's agent view turns on fast mode for background sessions dispatched afterward, and `/fast off` turns it off. Before using it, pick a model that supports fast mode with `/model`. Even then, a session starts in fast mode only if fast mode is available to you. The hint under the dispatch input tells you whether new sessions get it; the agent view header is not the place to check. `/fast` needs Claude Code v2.1.299 or later, and agent view (`claude agents`) is in research preview.